**Trying to group Claude cloud session transcripts by project, but every one comes back with `claude_project_id: null`. Do none of our sessions belong to a project?**

You can't conclude that from the transcript call. The Compliance API's remote session messages endpoint (Claude Enterprise only) wraps its messages with a `session` envelope, and there `claude_project_id` is always `null`, whatever the session's real project. The same goes for `user.email_address` (the owner's email) and `started_by_user`.

Read those three values from the remote session list endpoint, `GET /v1/compliance/apps/sessions/remote`, and join the list entry to the transcript on the session's `id`. One field needs no join: `scheduled_task_id` in the envelope has the same value that the list endpoint reports.